**Q: Our OTel collector needs a token. I assumed adding it as a network secret on the cloud environment would authenticate Claude Code's export. Is that right?**

No, a network secret won't help here. Certain requests from a cloud session never receive the environment's network secret, and Claude Code's own telemetry export is among them, so the collector would see the export without it. Putting the token in the environment's variables, such as in `OTEL_EXPORTER_OTLP_HEADERS`, is also a bad idea, because anyone using the environment can read them. For Claude Code sessions in Anthropic-hosted environments, a collector that requires a credential should have its whole export configured through your organization's server-managed settings. That route doesn't configure Claude Tag sessions.